How much will a month of rules answers cost? The maker of a board-game companion app expects about 10 million input tokens and 2 million output tokens on Claude Sonnet 5.5, with the same rulebook sent again and again.

At base rates, Claude Sonnet 5.5 charges $2 per million input tokens (MTok) and $10 per million output tokens, so that traffic comes to $20 plus $20, or $40. The repeated rulebook suits prompt caching: writing it to the cache costs $2.50/MTok for the 5-minute option or $4/MTok for the 1-hour option, and reading it back costs $0.10/MTok. That read rate is 5% of this model's base input price; the percentage differs on other models.

Work that can wait, such as pre-writing an FAQ for each game, fits the Batch API, which takes 50% off both input and output.